Alerting a user to a poor connection requires a threshold. The Zoom plugin's Service Quality Monitoring example for the Meeting SDK for Windows compares each incoming quality level against one `ConnectionQuality` constant and prints a `[WARNING]` line if the level is at or below it. In that enum, `Conn_Quality_Unknown` and `Conn_Quality_Very_Bad` are declared before the threshold value. The comparison sits in the `onUserNetworkStatusChanged` callback, where `typeStr` holds the media label, and the constant it uses is `Conn_Quality_Bad`.

```cpp
if (level <= Conn_Quality_Bad) {
    std::cout << "[WARNING] Poor " << typeStr << " quality detected!" << std::endl;
}
```